**Q: What does Anthropic say top chip teams are doing with AI beyond code completion?**

In its description of the webinar "Claude Code for Semiconductor Teams," Anthropic says that leading hardware and software engineering teams are "moving beyond autocomplete to build AI-native semiconductor workflows." It attributes two effects to those workflows: they compress SDLC (software development life cycle) timelines, and they accelerate manufacturing R&D. This is Anthropic's own characterization of what such teams are doing, and the webinar invites attendees to learn how they do it. The session, run by Anthropic's Applied AI team as an open ask-me-anything, is available on demand.